**Q: Python snippet for fixed-length chunks with overlap?**

The Claude Academy course "Claude with Amazon Bedrock" uses this character-based function for RAG (Retrieval Augmented Generation) chunking:

```python
def chunk_by_char(text, chunk_size=150, chunk_overlap=20):
    chunks = []
    start_idx = 0
    
    while start_idx < len(text):
        end_idx = min(start_idx + chunk_size, len(text))
        chunk_text = text[start_idx:end_idx]
        chunks.append(chunk_text)
        
        start_idx = (
            end_idx - chunk_overlap if end_idx < len(text) else len(text)
        )
    
    return chunks
```

Each pass of the loop takes up to `chunk_size` characters (150 by default), and `min` keeps the slice from running past the end of the text. The next chunk starts `chunk_overlap` characters (20 by default) before the previous one ended, so neighbors share text at the boundary. Once a chunk reaches the end, `start_idx` becomes `len(text)` and the loop stops.